At a medical billing company, the Primary Owner of the Claude Enterprise organization has already activated HIPAA compliance and accepted Anthropic's Business Associate Agreement (BAA). Now an engineer wants Claude's help in his terminal while he debugs a claims parser that contains real patient records, and he asks whether that session falls under the agreement.

It does not yet. Claude Code (local mode) and Claude Cowork (local mode) need one more step: the Primary Owner must also apply the HIPAA configuration to both products. "Local mode" means a session running on a member's own computer, namely Claude Code in the terminal, Claude Code in the Code tab of Claude Desktop, or Cowork in Claude Desktop. The HIPAA configuration is an organization setting that brings these under the BAA.

The engineer should wait until the Primary Owner of the HIPAA-ready Enterprise organization confirms that the configuration is applied.